Tomasz administers infrastructure for a logistics company that runs Claude on Google Cloud's Agent Platform in several regions. He needs to point one region at a different storage bucket, and he worries that a request mentioning only that region might reset the settings of the others.

The call he needs is "Update Google-Managed Project Data Controls", a beta endpoint in the Claude API's organization Providers group:

```
POST /v1/organizations/providers/google/projects/{project_number}/data_controls
```

With his Google Cloud project's number in place of `{project_number}`, this endpoint turns a control on or off, or changes the key or bucket set for a region. Controls and regions left out of the request stay as they are. Tomasz can therefore include only the region whose bucket is changing. The other regions keep their current keys and buckets, and any control he does not mention remains on or off as before.